**Somebody mentioned 300k-token outputs from Haiku 5.5. What do I have to send to get that, and does it work on a normal request?**

Two conditions apply. The request has to go through the Message Batches API, and it has to carry this beta header value:

```
output-300k-2026-03-24
```

With both in place, Claude Haiku 5.5 (`claude-haiku-5-5`) supports up to 300k output tokens. The larger limit is a beta feature and doesn't extend to ordinary calls: on the synchronous Messages API, the maximum output for this model is 128K tokens. Moving the long-output job to batches also changes the price, since Batch API requests get a 50% discount on input and output.